**`cloud` vs `self_hosted` for a Claude Managed Agents environment: what's the real difference?**

It comes down to who operates the container in which tools execute. Under `config.type: "cloud"`, Anthropic runs it. Under `config.type: "self_hosted"`, bash, file operations and code execute on infrastructure that you run, picked up by a worker process of yours.

The agent loop sits on Anthropic's orchestration layer in either case, and sessions point at either kind of environment through `environment_id` in the same way. Choosing `self_hosted` does not cut Anthropic out of the data path: when a command prints text or a tool returns a file's contents, those inputs and outputs go to Anthropic's control plane for the model to read.